# Decision guide: which BigQuery job type to submit

A job sent to BigQuery's `jobs.insert` endpoint (`POST /projects/{p}/jobs`, where `{p}` is the project) sets exactly one of four objects: `configuration.query`, `configuration.load`, `configuration.extract` or `configuration.copy`. The choices below follow the bigquery-api skill in Anthropic's claude-tag-plugins repository. GCS is the storage addressed by `gs://` URIs.

**Is the data in GCS and needed in a table?** Choose `load`. List the files in `sourceUris` and name the `destinationTable`. The `sourceFormat` field takes `CSV`, `NEWLINE_DELIMITED_JSON`, `PARQUET`, `AVRO` or `ORC`. The remaining key fields are `schema`, `autodetect`, `writeDisposition`, `skipLeadingRows` and `fieldDelimiter`.

**Is the data in a table and needed in GCS?** Choose `extract`. Set `sourceTable`, `destinationUris`, `destinationFormat` and `compression`, which is `GZIP` or `NONE`. For sharded output, put `*` in the URI, as in `gs://bucket/prefix-*.csv`.

**Are both ends tables?** Choose `copy`. It reads from `sourceTable` or `sourceTables[]`, writes to `destinationTable`, and accepts `writeDisposition`. Its `operationType` is `COPY`, `SNAPSHOT`, `RESTORE` or `CLONE`.

**Does SQL produce the result?** Choose `query`. If it writes to a destination table, two more settings need a decision:

- `createDisposition` defaults to `CREATE_IF_NEEDED`, and the other option is `CREATE_NEVER`.
- `writeDisposition` defaults to `WRITE_EMPTY`, under which the job fails when the destination holds data. A destination that already has rows therefore calls for `WRITE_TRUNCATE` or `WRITE_APPEND`.